Effort is a Claude API setting with levels that a developer can lower to get faster replies from a customer support agent. It comes first in the order of speed fixes: an agent that began on Claude Opus 5.6, the suggested starting model, stays on that model while effort is reduced. Switching to a different model comes afterward. If retrieval-augmented generation (RAG), tool use or long prompts still leave replies too slow, the next step is to try Claude Haiku 5.5.